**plan-payroll: how the recap format is chosen**

The plan-payroll skill, part of Anthropic's Small Business plugin in the GitHub repository anthropics/knowledge-work-plugins, ends with a Step 4 recap covering the cash verdict, the reminders sent, the projected cash position and the staged payroll run. It instructs Claude to deliver that recap in the format the business owner has already chosen. The choice is stored as `Output preference` inside the `## Business context` block, a rule set by the plugin's shared style guide, `shared/artifact-style.md`. The instruction is explicit on one point: "never default to a markdown file."